The session viewer in the Console displays a Claude Managed Agents (beta) session without requiring any code. It presents four things: the transcript, per-tool stats, the cost and the threads. A single event can be linked to directly with the deep-link parameter `?event={event_id}`, where `{event_id}` is replaced by the ID of that event.